An indie game studio has a community bot that pulls in fresh patch news. Procurement may move the account from the Claude API to a cloud provider, and the programmer wonders whether to start writing a replacement lookup service just in case.

For most destinations that work is unnecessary. Claude's web search tool is available on all models, through both the Messages API and Managed Agents, on three platforms: the Claude API, Claude Platform on AWS, and Claude Models on Google Cloud (Anthropic managed). On Microsoft Foundry (hosted on Anthropic), it is available on all models through the Messages API.

The hosting variant deserves a check before signing. Claude Models on Google Cloud (Google managed) and Microsoft Foundry (hosted on Azure) offer only the basic version, `web_search_20250305`, via the Messages API and without dynamic filtering, the feature where Claude runs code to filter results.